**Q: I'd love to read the raw findings before they get turned into a polished report. Where does the research demo keep what it found online, and which agent collects it?**

Look in `files/research_notes/`. In the Multi-Agent Research System, the `research-agent` demo in `anthropics/claude-agent-sdk-demos`, the Researcher subagents gather information from the web, and each one saves its findings to that folder as Markdown files. A Researcher has two tools: `WebSearch` for finding information and `Write` for saving it. The Lead Agent, which coordinates the run, spawns the Researchers in parallel after breaking your request into 2-4 subtopics. The notes are separate from the finished PDF report, which the Report Writer subagent later puts in `files/reports/`.